**Q: I'd like my Claude Code plugin to look friendly, so can I set its name to "Team Review Tools" in `plugin.json`?**

Not with spaces. The `name` field in a Claude Code plugin's manifest, `plugin.json`, is required and must not contain any. It identifies the plugin, and it also becomes the prefix on every skill and agent the plugin provides. With `"name": "team-review-tools"`, a skill called `hello` runs as `/team-review-tools:hello`.

Put the readable wording in `description`, which is the text users see for the plugin in `/plugin`:

```json
{
  "name": "team-review-tools",
  "description": "Review tools for our team"
}
```